**I'm writing a parser for the Compliance API's transparency log consistency response. What comes back?**

For the Access Transparency transparency log (beta), `GET /v1/compliance/transparency_log/consistency` returns a JSON object with three fields:

- `type` is a string whose value is always `transparency_log_consistency_proof`.
- `hashes` is an array of strings. Each is a base64 proof hash, and they appear in RFC 9162 order.
- `checkpoint` is a string holding the most recent signed checkpoint, which is the one the proof leads to.

There is no separate size field among the three. Read the current tree size out of `checkpoint`, which carries it. Response shapes can change while the feature is in beta.